Token-efficient tool use, which let Claude 3.7 Sonnet call tools with fewer output tokens, was enabled by adding a beta header to a tool use request. The header was:

```
token-efficient-tools-2025-02-19
```

Developers working through the SDK had to use the beta SDK with:

```
anthropic.beta.messages
```

When Anthropic announced the feature on March 13, 2025, it was in beta on the Anthropic API, Amazon Bedrock and Google Cloud's Vertex AI.